**Q: Need a copy-paste Python call: Claude Opus 5.6, system prompt cached for a full hour.**

Use manual prompt caching in the Claude API Python SDK. Write `system` as a list containing a text block, and give that block a `cache_control` object whose `ttl` (time-to-live) is `"1h"`:

```python
import anthropic

client = anthropic.Anthropic()

response = client.messages.create(
    model="claude-opus-5-6",
    max_tokens=16000,
    system=[{
        "type": "text",
        "text": "You are an expert on this large document...",
        "cache_control": {"type": "ephemeral", "ttl": "1h"}
    }],
    messages=[{"role": "user", "content": "Summarize the key points"}]
)
```

Swap in your own system text and question. Without the `ttl` key, the lifetime falls back to the 5-minute default. Keep the text byte-for-byte identical across calls, since caching is a prefix match and any change in the prefix invalidates everything after it.